**Q: Zoom Docs MCP tool names?**

There are two official documented ones, according to the zoom-mcp skill in the partner-built Zoom plugin in Anthropic's knowledge-work-plugins repository: `create_file_with_content` and `get_file_content`. Both belong to `zoom-docs-mcp`, the dedicated MCP (Model Context Protocol) server that the skill names for Zoom Docs creation and retrieval. `create_file_with_content` is the tool that the plugin's "Create a Zoom Doc" example calls to make a new document from a file name and some content, and `get_file_content` covers the retrieval side. The example's meeting tools, `search_meetings` and `get_meeting_assets`, are described separately as Zoom MCP retrieval tools and are not among the two docs tools.